Working with AI systems effectively, efficiently, ethically, and safely is a skill that can be split into four connected competencies. Delegation, Description, Discernment, and Diligence fit together as the Two Nested Loops. The model that defines fluency this way is the AI Fluency Framework, which Claude Academy presents in its course "AI Fluency for creative work".